A documentation lead named Tomas scores his Q&A assistant by exact text match, so good paraphrases fail. An LLM judge, meaning a model that grades each generated answer against a reference answer, fits better. The Claude Cookbook guide "Retrieval augmented generation" (July 2, 2024) recorded a run with Claude 3.5 Sonnet judging answers from Claude 3 Haiku. That judge graded on substance. It generally passed answers with different wording, or with extra detail that did not contradict the reference. It failed answers that left out a critical piece, even when the rest was accurate: a reply about voyage-code-2 named the right model and the 17% improvement but omitted its state-of-the-art results on general-purpose corpora, and was marked `false`. Tomas should therefore check failed answers for a missing point. Absolute scores will differ on current models.